**Q: Can I turn on web search halfway through a tool runner conversation in the Anthropic TypeScript SDK? It has no `run` function, so who executes it?**

The API does. With `betas: ['inline-tools-2026-09-15']` set on the `BetaToolRunner`, pass the server tool's raw definition to `addTools()`:

```ts
runner.addTools({ type: 'web_search_20250305', name: 'web_search' });
```

A raw definition is sent as given and is never run by the tool runner, which is what you want for server tools. Two side effects matter. The runner stops running any tool that has the same name as the raw definition. And if the raw definition is a client tool, a call to it gets the same "not found" error result as when that definition is passed in `tools`.